A nurse educator at a hospital network belongs to both the Clinical Staff group and the Training group in Claude, and each group has a different monthly cap per person. Omar, the billing admin, needs to know which cap she gets.

On Claude Enterprise plans, the Multi-group spend limit setting answers that. It applies whenever a member is in more than one group that has a spend limit. To set it, Omar finds "Member limit from groups" in the Spending defaults section and picks "Higher group limit" or "Lower group limit" from the dropdown. With the first choice the educator gets the larger of her two group limits, and with the second she gets the smaller.

The setting matters only when she has no individual spend limit. An individual limit applies regardless of group membership.